**Deleting `worker_token_key` on Docker Compose**

Deleting `worker_token_key` replaces the key that signs workers' tokens in self-hosted Claude Managed Agents. During an upgrade on Docker Compose, right after the database backup, stay in the old Compose directory and run:

```bash
docker compose stop cma-server
echo "DELETE FROM store_config WHERE key = 'worker_token_key';" \
  | docker compose exec -T postgres sh -c 'psql -U "$POSTGRES_USER" -d "$POSTGRES_DB"'
```

On 0.15.0 or earlier, stop `cma-onprem` in place of `cma-server`. If you've already upgraded, stop running work first, run both commands in the running stack's directory, and start the new release again.